**Moving a multi-turn assistant to streaming: does fallback come along?**

*It works in our blocking calls today. I'm wondering about the stream, and about what history to return after another model replies.*

It comes along. Server-side fallback, which retries a request on another model after a safety-classifier refusal, works with or without streaming. Anthropic's reference on server-side fallback responses covers what a response holds after a fallback in each mode and what to send back on the next turn.

`fallbacks` covers one request only. With message threads, send it on every request of a thread or on none, and note that a turn written by a fallback model isn't stored. The feature is in beta (`server-side-fallback-2026-07-01`) on the Claude API and Claude Models on Google Cloud (Anthropic managed).